The anthropic-sdk-rust `CLAUDE.md` asks for one logical change per PR, with a large feature split into stacked PRs. A replaced PR is closed with a link to the new one. A behavior change is ported to the other SDKs with sibling PRs linked, or the author says why it is specific to this language. The description says what was wrong, what changed and how it is known to work. It lists every new public name, parameter and option, and calls out behavior changes, wire-level changes, breaks in hand-written API, divergence from other SDKs and anything unverified. It is updated when the scope changes.